**Q: What goes under "Recommend" at the step 4 check-in in single-agent-loop-kit? Just keep or revert?**

It carries more than that. Step 4 of the skill in Anthropic's single-agent-loop-kit turns a subagent handoff into a tool call, and its check-in has Found, Recommend and Need parts. Recommend states one of keep, fix or revert, or more reps when the result is unclear, and gives the reason.

It also names the next item on the worklist, along with that item's token estimate from the baseline. The estimate comes from `estimate.py` and is shown next to what the current run used. All of this remains a recommendation, because the person decides what happens next.